During a joint bug hunt in a Slack channel shared by a game studio and an outside QA firm, one of the QA testers tries to quiet Claude by typing `@Claude !mute`. It has no effect, and he asks the studio's producer why.

Claude Tag limits its commands in a Slack Connect channel, which is a channel shared with another company. Members of the organization that Claude belongs to, here the studio, can send `@Claude` followed by one of five commands:

```
@Claude !help
@Claude !mute
@Claude !unmute
@Claude !restart
@Claude !fast
```

People from the other company can use only `!help`, so the tester can't mute Claude, and the producer or another studio member has to send `@Claude !mute`. Claude Tag commands outside this list do nothing in a Slack Connect channel.